Picture a chat interface with a Stop button on top of a Claude Managed Agents session. Pressing it should not flip the display to "stopped" right away, because the session runs on to a safe boundary before it becomes idle. What the button's handler sends is an ordinary session event whose type is `user.interrupt`, shown here with the TypeScript SDK's beta sessions API:

```ts
async function onStopClicked() {
  await client.beta.sessions.events.send(session.id, {
    events: [{ type: 'user.interrupt' }],
  })
}
```